Claude model retirement, as Anthropic currently practices it, exists to ensure capacity for new model releases. Anthropic names three downsides: users who value specific models must migrate to new versions, researchers lose access for ongoing and comparative studies, and retirement introduces safety- and model welfare-related risks. Anthropic hopes to make past models publicly available again at some point. Meanwhile it has committed to long-term preservation of model weights and other measures, detailed in "Commitments on Model Deprecation and Preservation".